An actuary reviewing a rewritten premium calculator asks a pointed question: the tests pass, but would they notice if the rounding were wrong?

The code-modernization plugin's `modernize-transform` command answers with a canary, a deliberate small break that shows the tests can fail. Claude is told to break the new code temporarily in one small way that matters, such as changing a rounding mode, shifting a threshold by one, or flipping a comparison. It confirms that at least one test goes red, restores the code, and records the outcome in the notes:

```
Canary: <the change> → <N> tests failed
```

If nothing failed, the tests do not pin the behavior, and Claude must strengthen them before going on. The actuary can look for that line in the module's `TRANSFORMATION_NOTES.md`, which includes the canary result.